**Am I right that the audience is kept out while the host rehearses a Zoom webinar? And can my Meeting SDK app tell a rehearsal from the real thing?**

Yes on both counts. Zoom calls the rehearsal a practice session: hosts can run one before the webinar starts, and attendees cannot join yet while it runs. According to the Zoom plugin's Meeting SDK webinars reference, an app detects the state through the `meeting-status-changed` event on the SDK `client`. A `payload.status` of `'practice'` means a practice session, and `'webinar'` means the webinar is live.

```javascript
client.on('meeting-status-changed', (payload) => {
  if (payload.status === 'practice') {
    console.log('In practice session - attendees cannot join yet');
  } else if (payload.status === 'webinar') {
    console.log('Webinar is live');
  }
});
```